**Two tools features of the Anthropic TypeScript SDK from September 2026**

Starting a tool call before the streamed reply had finished became an option in the Anthropic TypeScript SDK with release 0.129.0 on 2026-09-28. Ten days before that, on 2026-09-18, release 0.127.0 had extended the SDK's tool runner with a method whose name refers to compacting ahead of the next turn: `compactBeforeNextTurn()`.